Noor builds a Python Model Context Protocol (MCP) client for a university lab. One of the servers it connects to collects papers and then expects the client to get Claude to summarize them, so her client needs a function that answers those requests.

This arrangement is MCP sampling, and the function she needs is a sampling callback. It receives the server's request in `params`, calls Claude with `params.messages` using the Anthropic SDK, and returns a `CreateMessageResult`:

```python
async def sampling_callback(
    context: RequestContext, params: CreateMessageRequestParams
):
    # Call Claude using the Anthropic SDK
    text = await chat(params.messages)

    return CreateMessageResult(
        role="assistant",
        model=model,
        content=TextContent(type="text", text=text),
    )
```

In this example, `chat` stands for the code that calls Claude, and `model` identifies the model. Noor then passes the callback when she initializes her client session.